**Q: I'm new to Claude and keep seeing "5.6" mentioned. What did Anthropic release, and how does it relate to the 5.5 models?**

Anthropic announced two models in its changelog: Claude Opus 5.6 and Claude Sonnet 5.6. The entry said that both were available and called them "smarter models for everyday coding and professional work." According to Anthropic, the pair improved on Claude Opus 5.5 and Claude Sonnet 5.5 in those same two areas, coding and professional work. The announcement described Opus 5.6 as able to work for hours with little steering on complex jobs, and Sonnet 5.6 as built for high-volume tasks such as fixing bugs, drafting reports, and filling in forms.